Priya operates a gateway that rate-limits MCP traffic per tenant. It reads the tenant from a header that copies a value from the request body, and it never opens the body. She asks whether that header can always be believed.

The Model Context Protocol (MCP) Streamable HTTP transport, revision 2026-07-28, has guidance for intermediaries like hers that enforce policy, such as routing or rate-limiting by tenant, on mirrored headers. The gateway SHOULD check that the `MCP-Protocol-Version` header indicates a version that requires header–body validation. When the version is older, or the header is missing altogether, the gateway SHOULD reject the request, because the header values would be unvalidated. Priya puts the version check first in her rules, so the tenant header is used only on requests that pass it.